**The handler of a custom tool**

The handler is the async function that runs when Claude calls a custom tool in the Claude Agent SDK, in Python or TypeScript. It receives the validated arguments and must return an object. That object has one required field, `content`, an array of result blocks. Two fields are optional: `structuredContent`, a JSON object with machine-readable data, and `isError`, which signals a tool failure.

```typescript
import { tool } from "@anthropic-ai/claude-agent-sdk";
import { z } from "zod";

const double = tool(
  "double",
  "Double a number",
  { value: z.number() },
  async (args) => ({
    content: [{ type: "text", text: `${args.value * 2}` }]
  })
);
```